**Q: I have both a ZAK and an OBF token for my Zoom web bot. I assume I can pass both to the join call to be safe?**

You can't. In the Zoom Meeting Web SDK the `zak` and `obfToken` fields are mutually exclusive, so use only one, as the Zoom plugin's bot-authentication reference warns. The OBF (On-Behalf-Of) token goes into `ZoomMtg.join` as `obfToken`, next to the JWT `signature` (always required), `sdkKey`, `meetingNumber`, `passWord` and `userName`:

```javascript
ZoomMtg.join({
  signature: signature,      // JWT signature (always required)
  sdkKey: clientId,
  meetingNumber: meetingNumber,
  passWord: password,
  userName: "Meeting Bot",
  obfToken: obfToken,        // OBF token (NOT zak)
  success: (success) => console.log('Joined'),
  error: (error) => console.error(error)
});
```

A join that uses a ZAK (Zoom Access Key) token sets `zak` and leaves `obfToken` out.